Wind closed the summit gondola at a ski resort in the morning, and the resort's chat app told Claude so mid-chat. By noon the gondola is running again. The developer plans to search the history and delete the morning notice, fearing that two contradictory notices will confuse the assistant.

Deleting is unnecessary. In the Claude Messages API, when mid-conversation system messages (`role: "system"` entries inside `messages`) conflict, the later one takes precedence. On a supported model such as `claude-opus-5-6`, the app simply appends the update after the newest `user` turn:

```json
[
  { "role": "user", "content": "Best run for beginners?" },
  { "role": "system", "content": "The summit gondola is closed. Do not suggest it." },
  { "role": "assistant", "content": "Try the lower meadow run." },
  { "role": "user", "content": "Can I get to the top now?" },
  { "role": "system", "content": "The summit gondola has reopened and may be suggested." }
]
```

Leaving the older notice in place also keeps earlier turns unchanged, which preserves the cached prefix when prompt caching is enabled.